**When the schedule fires and nobody is at the keyboard, how does my Claude agent know what to do?**

You tell it in advance with initial events. A scheduled deployment in Claude Managed Agents (beta) must have at least one, and it is what starts the work in each session the deployment opens. The event can be a `user.message` or a `user.define_outcome`. In the Python SDK it goes in the `initial_events` argument of `client.beta.deployments.create`:

```python
initial_events=[
    {
        "type": "user.message",
        "content": [{"type": "text", "text": "Run the weekly compliance scan."}],
    },
],
```

If you define the deployment in a file for `ant apply`, write the instruction below the frontmatter, and that text becomes the `user.message`.